Producing a weekly science podcast keeps Oluwaseun busy, and the video versions go up on YouTube. Before planning next season, he wants a report on how the channel has performed each day and which episodes drew the most response.

Reporting of that kind is what video-insights does. It is part of Windsor.ai for YouTube & Video, the read-only Claude marketplace plugin made by Windsor.ai, and it reports on YouTube channels through Windsor.ai. Its coverage includes daily views, watch time, average view duration, likes, comments, shares, and subscribers gained and lost. It also reports top videos by views, watch time or engagement. For Oluwaseun's question about response, ranking by engagement is the relevant option, while average view duration tells him how long people typically watch. His channel is connected first during setup, which the plugin's video-get-started component handles.